**`claude --plugin-dir` for a local Claude Code mod**

The `--plugin-dir` flag starts Claude Code with a local mod, and its value is the path to the mod's directory. For a mod in a directory named `gallery`, run this in the shell from the directory that holds `gallery`:

```bash
claude --plugin-dir ./gallery
```

Once Claude Code is running, enter the mod's command at its prompt. For this mod the command is `/gallery`. A mod stored under another directory name needs that name in place of `gallery`.